Verification without a link is a possible result for an Azure subscription in Claude Platform's Verification Portal. Access passed the check, so leave the Azure setup untouched. What comes next depends on who uses Claude. If your own customers use it through your product, contact your account team and don't link again. In every other case, follow the specific message that the portal displays.